The top-level object of a hillclimb v2 `state.json`, the file that feeds Claude Platform's eval report renderer, is JSON with `snake_case` field names. It carries a schema identifier, three required arrays and several optional fields, marked below with a question mark.

```ts
{
  schema: "hillclimb/v2",
  source?: { path, n_files, content_sha, generated_at },
  metrics: Metric[],          // required
  perf_fields?: PerfField[],
  variants: Variant[],        // required
  examples: Example[],        // required
  metrics_md?: string,
  summary?: { /* narrative, best_variant, headline_metric, test, val, train */ },
}
```